**Why a newly created Anthropic resource resists teardown**

A resource created with default settings through the Anthropic Terraform provider may refuse to go away: `terraform destroy` stops with an error, and the resource is neither archived nor deleted. Nobody needs to have enabled anything for this to happen, because the safeguard is active by default on the resources that have it. Only some resource types carry it. The feature is called deletion protection.